Human review of a tool's calls before they execute requires the `always_ask` permission policy in Claude Managed Agents. That policy pauses the call for your approval, so put it on each tool that needs a person's sign-off. Server-side evaluation cannot fill this role. Under the policy named `auto`, a call judged safe by the server goes ahead without anyone looking at it first, and what the call does may be impossible to undo. Do not count `auto` as a human checkpoint.